# Code review: a Python build step that zips a plugin for Claude Enterprise

This script builds the archive later sent to the Plugins API's `POST /v1/organizations/plugins`.

```python
import json, pathlib, zipfile

manifest = {"name": "Deploy_Helper", "description": "Deployment tools"}

with zipfile.ZipFile("deploy-helper.plugin", "w", zipfile.ZIP_LZMA) as z:
    z.writestr("plugin.json", json.dumps(manifest))
    z.write("bin/deploy.sh")
    z.write("fixtures.zip")
    for p in pathlib.Path("docs").rglob("*"):
        z.write(p)
```

**Compression.** The `.plugin` extension is fine, as is `.zip`, but LZMA is not. Archives must use DEFLATE or STORE, with no encryption and no symbolic links.

**`fixtures.zip`.** No file inside an upload may end in `.zip`. Packaged MCP servers (`.mcpb`, `.dxt`) are permitted.

**Manifest.** Exactly one is required, at `.claude-plugin/plugin.json`. `Deploy_Helper` breaks the `name` rule twice: uppercase letters and underscores are rejected, as are spaces and other punctuation. Use lowercase letters of any alphabet, digits, and hyphens, 64 characters at most: `deploy-helper`. `displayName` is capped at 64 characters and `description` at 500.

**`bin/deploy.sh`.** Nothing may sit under a top-level `bin/` directory, so move the executable.

**The `docs` loop adds paths unchecked.** Each path must be relative, free of `..`, and built only from letters, digits, spaces, and `_ . - / ( ) ,`. Paths that differ only in case, Unicode normalization, or trailing dots and spaces collide, as `Read.md` and `read.md` do.

**Missing size assertions.** Check for at most 5,000 files (Anthropic can raise this), 200 MB uncompressed, file names up to 255 characters, and paths up to 472 characters and 12 levels. A single wrapping top-level folder is allowed and counts toward both path limits; the file name counts as a level. A request body over 200 MB returns `413` `request_too_large` rather than `400`.